"The Founder's Playbook: Building an AI-Native Startup," published by Anthropic, tells AI-native startups at the Scale stage to build a defensible moat through accumulated depth. The guide traces that depth to three things: the expertise built into the product, the product's depth of integration with the other tools and platforms its users rely on, and proprietary system data and workflows. Founders who have been building consistently in one direction, on consistent infrastructure, now have something hard to replicate, according to the guide.